Lights, locks, thermostat, blinds: a smart-home controller describes a long list of functions to Claude on every call. Its developer assumes that each description needs its own tag to be reused, and sees no way to tag them all.

One tag is enough. With prompt caching in the Messages API, `cache_control` on the last tool definition in the `tools` array caches all tool definitions. That tool and every tool defined before it are cached as a single prefix, which uses one of the four cache breakpoints.

```json
{
  "model": "claude-opus-5-6",
  "max_tokens": 1024,
  "tools": [
    {
      "name": "set_lights",
      "description": "Turn the lights in a room on or off",
      "input_schema": {
        "type": "object",
        "properties": { "room": { "type": "string" } },
        "required": ["room"]
      }
    },
    {
      "name": "lock_door",
      "description": "Lock a named door",
      "input_schema": {
        "type": "object",
        "properties": { "door": { "type": "string" } },
        "required": ["door"]
      },
      "cache_control": { "type": "ephemeral" }
    }
  ],
  "messages": [{ "role": "user", "content": "Lock the garage and dim the kitchen." }]
}
```

Only `lock_door` carries the marker, yet `set_lights` is cached too.